Appliance repair technicians upload long service manuals to a PHP troubleshooting tool, which splits them into pieces before sending them to Claude. The piece size depends on a constant that someone typed into a config file, and nobody remembers which model it described.

The number the tool needs is the model's context window, and the Claude API PHP SDK can look it up. `$client->models->retrieve($id)` fetches one model by its ID, and the `maxInputTokens` property on the returned model is the context window:

```php
$model = $client->models->retrieve('claude-opus-5-6');
echo $model->maxInputTokens, "\n";
```

The splitting logic can use this value in place of the typed-in constant. If the tool later switches to a different model ID, the same call returns that model's figure. No list call or paging is involved, because `retrieve()` returns a single model.